**Q: What stops a commerce agent from adding a made-up product ID to the cart?**

Anthropic's guide to effective commerce agents has the harness, the code that runs the agent and its tools, keep a per-session record of every ID the server has handed the model. That record is the only key any write or render accepts. The cart takes only product IDs the server returned to that session, and merchant tools take only listing and campaign IDs the agent has actually read. An ID that arrived some other way is refused before the backend sees it, whether it was hallucinated, pasted in by a user, or planted in a review.